`SandboxIgnoreViolations` is the Python Agent SDK type for the `ignoreViolations` sandbox setting, defined as `dict[str, list[str]]`. It removes selected violations from the sandbox's violation report. A key matches part of a command, with `*` standing for every command, and its value lists text to look for in a violation line. The setting changes reporting only, and a matching access remains blocked.

```python
sandbox_settings = {
    "enabled": True,
    # hides violations that mention /etc/hosts
    "ignoreViolations": {"*": ["/etc/hosts"]},
}
```